Anthropic's guide "The AI Investment Firm" reports that some investment firms have built in-house analyst assistants on Claude. Analysts put questions to the assistant in plain English, and it writes the Python, builds the charts, and iterates on the analysis. Systematic managers pair the assistant with batch pipelines that turn their archives of filings, transcripts, and news into features.